An engineering manager at an electronics marketplace reviews her team's tests for their shopping agent. All of them confirm that something happens when it should, and none confirms that it stays away when it should not.

The `commerce-evals` skill, in the commerce-builder Claude Code plugin from anthropics/commerce-agents, states an authoring rule for this: "Every positive has a negative." For each case that asserts a component, a skill load, a gate, a disclosure, or a memory write, another case in the same niche asserts its absence. A refusal case likewise has a should-serve counterpart, where the agent is expected to help.

The case's `expected` keys come in matching forms. One case might assert:

```json
"expected": {"skill_loaded": "..."}
```

and its neighbor:

```json
"expected": {"skill_not_loaded": "..."}
```

The keys `ui_components` and `no_ui` can be paired in the same way.